Claude Tag read-only mode leaves two paths open for adding Slack workspaces and closes a third. An organization owner may make a new connection to a workspace or Enterprise Grid. Using Claude in a Grid workspace for the first time is also allowed and sets the workspace up automatically. Adding a workspace of an already connected Grid by hand is refused. The mode governs manual changes in claude.ai and Slack and goes with the Claude Tag API, in beta for Claude Enterprise organizations only.